Offer packages can be waiting each weekday morning for candidates who moved to Offer overnight. In Claude Cowork, ask Claude to check the hiring folder on weekdays at 9am, run your saved `/offer-package` skill for each such candidate, and write the email draft, filled offer, and HTML deck to `Hiring/<role>/offers`. Claude can reach a local folder during the run only while the computer is on, awake, and has the Claude desktop app open. The feature is a scheduled task, also available through Scheduled in the sidebar.